Testing the channel contract in Claude Code, with messages going into a session and replies coming back out, can be done without connecting any outside service. A simple browser page handles both directions: text typed there reaches the Claude Code session, and the assistant answers in-thread. The plugin that provides this page is fakechat, available in the `claude-plugins-official` marketplace.